**Values accepted by `sdk_languages` on the async tool tutorial**

The `sdk_languages` query parameter selects which language's program you get from the Claude docs tutorial "Build an async tool loop", which covers async tools on the Messages API. For a language other than Python, append it to the tutorial's URL with one of seven names: `typescript`, `csharp`, `go`, `java`, `php`, `ruby` or `rust`. C# is spelled `csharp`:

```
?sdk_languages=csharp
```

Use the program that comes back as your starting point.